Messages between agents get screened before delivery in Claude Code v2.1.222 or later. The auto mode classifier does the screening when Code Mode is off, and it also does so in plan mode whenever the classifier is reviewing commands. Two configurations can let a message bypass the check: a `PreToolUse` hook that returns `"allow"`, or an allow rule matching the messaging tool. That tool is `SendMessage`.